A senior buyer at a valve plant distrusts any number she cannot find in the original quote. When a comparison does not say where a price came from, she opens every attachment and types the figures in again herself.

The supplier-quote-request skill in the Claude for Manufacturing plugin requires a Source column on every bid comparison table. The column names each bid's file and page, sheet or email. The entry has to be specific: the skill's example is `bid_example-finishing_2026-10-22.txt`, and a general label such as "the bid files" does not qualify.

The column is not optional, and the stated reason describes her habit: "a figure a buyer cannot trace back is one they will re-key."